`--transform-error` is the flag in Anthropic's `ant` CLI that shapes an error response from the Claude API. It mirrors the success path, where `--transform` extracts fields from a successful response. In the example, retrieving a beta Managed Agents agent with the made-up ID `bogus` fails, and the path `error.message` together with `-r` extracts the error message.

```sh
ant beta:agents retrieve --agent-id bogus --transform-error error.message -r
```